Scott Wu, CEO of Cognition (the company behind the AI software engineer Devin), told Anthropic that an autonomous agent faces a fundamentally different bar than a code-completion tool does. His reason was that users systematically under-specify tasks and hold context the agent doesn't have. The agent therefore has to clarify, ask the right questions back, and infer intent correctly. Wu said this matters because a wrong starting point means the entire trajectory goes off course.